No return value comes from two methods of the Zoom Meeting SDK React Native wrapper, while two others produce a number through a promise. According to the Zoom plugin in Anthropic's knowledge-work-plugins repository, the pair typed `void` is `cleanup()` and `updateMeetingSetting(config)`. The pair typed `Promise<number>` is the one used for entering meetings, namely `startMeeting(config)` and `joinMeeting(config)`.

```ts
cleanup(): void
updateMeetingSetting(config): void
startMeeting(config): Promise<number>
joinMeeting(config): Promise<number>
```